**Setup endpoint checks on every call**

The setup endpoint for express admin setup in Enterprise Managed Auth (Claude Team and Enterprise plans) confirms four things on each call: the token carries `ema_issuer:manage`, the approver administers the workspace, no other customer's workspace has registered the issuer, and the issuer passes the admin settings checks. It accepts Claude issuer URLs, which use `https`, the exact host `identity.anthropic.com`, and the path `/issuers/<issuer-id>`. If the workspace has single sign-on set up, it also accepts the issuer URL of the identity provider account the workspace signs in through. Every other issuer is refused, even with administrator approval.